**Q: What counts as "passing" for a server certificate I issued for a Claude Enterprise MCP tunnel, and what's the next move when it falls short?**

Passing means seeing all three results from the pre-deployment OpenSSL 3 checks:

* **Trust:** `openssl verify` prints `tls.crt: OK`.
* **Hostnames:** The `subjectAltName` output shows each route's hostname, or the wildcard for your tunnel domain, as a `DNS:` entry.
* **Key:** The comparison of `tls.crt` with `tls.key` prints `key matches` with no passphrase prompt.

One missing result is enough to fail. In that case, compare both certificates, `ca.crt` and `tls.crt`, with the certificate requirements, and issue a server certificate that passes.